sell-on-eno is the seller-facing skill of the Eno.vn plugin for Claude Code. It lists and manages a shop's items, rentals, services or jobs on eno.vn, a marketplace in Vietnam. The skill creates listings that go live, fixes refusals, marks items sold, imports or syncs a catalogue, and reads views and leads.